Resumable Messages carry beta status on the Messages API across Amazon Bedrock, Amazon Bedrock (bedrock-runtime), Claude Platform on AWS and Microsoft Foundry (hosted on Azure). The feature pauses a long Claude turn and continues it in a later request with a resumption token. Each of the four offerings supports a different set of models: ten, eleven, eleven and seven, in that order. AWS GovCloud is excluded on both Bedrock offerings, and bedrock-runtime supports InvokeModel but not Converse.